For an annual review, a university IT administrator named Håkon wants his existing reporting script to reach as far back into the Claude Enterprise token history as it can. He is about to type a bare date from late 2025.

His script uses the legacy `GET /v1/organizations/analytics/usage_report` endpoint (Claude Enterprise plan, API key with `read:analytics`). Its required `starting_at` query parameter marks the inclusive start of the range and must be a timezone-aware RFC 3339 date-time, so a bare date does not qualify. Two limits apply. The value can be no earlier than 2026-01-01T00:00:00Z, which rules out 2025. On the first page, it must also fall on a UTC day no more than 456 days before the current UTC day. While January 1, 2026 is within that window, Håkon can send:

```
GET /v1/organizations/analytics/usage_report?starting_at=2026-01-01T00:00:00Z
```

New integrations should use `GET /v1/organizations/analytics/usage`.